Always using the latest stable package versions is a standing rule when a new Claude Agent SDK app is scaffolded. It applies at three moments. Before installing, Claude is to look up the current SDK release through WebSearch, WebFetch, or the npm or PyPI page for the package. At install time, the user is told which version is going in. Afterward, the installed version gets verified. Anthropic's agent-sdk-dev plugin sets this sequence in its `/new-sdk-app` slash command.